**Q: So Claude finishes reviewing my draft with the brand-review skill from Anthropic's marketing plugin. Then what? Am I left to apply everything on my own?**

A: Claude offers to keep going. The brand-review skill, in the marketing plugin of Anthropic's knowledge-work-plugins repository, tells Claude to close by asking "Would you like me to:" and giving four options:

- "Revise the full content with these suggestions applied?"
- "Focus on fixing just the high-severity issues?"
- "Review additional content against the same guidelines?"
- "Help you document your brand voice for future reviews?"

The first two act on the draft that was just reviewed, the third extends the review to other content, and the fourth prepares brand voice documentation for later reviews.